**Handling very large accessibility trees in browser use**

Fifty thousand characters is the output cap for an accessibility-tree read in the Claude API's browser use toolset (`browser_toolset_20260801`). The API does not apply it; your application's executor enforces the cap and mentions it in the result text. That notice lets Claude ask for less in two ways. One is a shallower tree, set through `depth`, which is 15 unless specified and cannot go below 1. The other is a single element's subtree, selected through `ref`. Both parameters belong to the `read_page` member.